The promotion rule of the model × effort cost walk for Claude requires a second eval run before a cell (a model tier and effort pair) becomes the incumbent, the current best configuration, whenever its margin over the quality floor is inside the noise bar. The noise bar is the score variation across repeat runs. In a replayed migration on a frontier-hard eval, the low-effort entry cell failed the floor and the same tier's medium-effort cell passed by one point, so the medium cell needed that second run.